**Learning Claude from the Beginning**

Claude Academy presents Claude as a thinking partner for big ambitions. The work happens in conversation, and three kinds of work illustrate the idea: reasoning through a problem, pressure-testing a draft, and making sense of a dataset. A newcomer who wants to use Claude in this way has three starting points on Claude Academy, and they differ in scope.

The broadest is *Claude 101*, which teaches the use of Claude for everyday work. It begins with a person's first conversation and with effective prompting. It then extends to projects, artifacts, skills, and connected tools.

*Getting started with Claude* concentrates on the opening steps. It answers three questions: what Claude can do, how to write a first prompt, and how to set up a task using one's own files and tools. A prompt is the message a person writes to Claude, so the second question arises for every user on day one.

*Intro to Projects* is devoted to a single feature. Projects can streamline a workflow with Claude by making conversations more organized and more efficient, and this resource teaches how.

The three overlap in places. Prompting appears in both *Claude 101* and *Getting started with Claude*, while Projects appear in both *Claude 101* and *Intro to Projects*. Someone who has never written a prompt is served by either of the first two. Someone who already talks with Claude comfortably, but whose conversations feel disorganized, can go directly to *Intro to Projects*.